**I manage a product category, so I'm neither an executive nor on the shop floor. Where do people like me fit in an AI rollout?**

Category managers belong to middle management in Anthropic's Enterprise AI Transformation Guide for Retail, together with digital marketing leads, store directors and customer service managers. The guide gives this group the job of bridging strategy and execution. That means identifying high-value AI use cases in your own domain, driving adoption while keeping quality standards in place, measuring the impact, and providing feedback that improves the AI's accuracy.